An administrator who wants a roster showing who belongs to a Claude Console organization, and which role each person holds, can build it with the Claude Admin API. Each member record supplies an identifier in `id`, an address in `email`, and the organization role in `role`. In Python, the records come from looping over `client.organization.users.list(limit=10)`.

```python
client = anthropic.Anthropic()

for user in client.organization.users.list(limit=10):
    print(user.email, user.role, user.id)
```